Every message to a parking-garage app's assistant has to trigger some lookup, so the request tells Claude that it must pick a tool. On the day the model ID changes from `claude-fable-5` to `claude-fable-5-2`, those requests fail.

This is forced tool choice, set through the Messages API parameter `tool_choice`. Claude Fable 5 accepts `auto`, `none`, `any` and `tool`. Claude Fable 5.2 rejects the two forcing forms, `{type: "any"}` and `{type: "tool", name: "..."}`, with a 400 `invalid_request_error`. The token counting endpoint rejects them as well.

The other two values still work on Claude Fable 5.2:

```python
tool_choice = {"type": "auto"}  # not forced; name the tool in the instruction
tool_choice = {"type": "none"}  # this turn must not call tools
```

The garage app switches to `auto` and names the lookup tool in its instruction.